**The CoinMarketCap plugin for Claude: an overview**

CoinMarketCap appears in the Claude marketplace as a plugin that a user can add to Claude. Its tagline reads "Real-time crypto market and on-chain data analysis." The listing calls the offering CoinMarketCap MCP and says that it provides professional tools for comprehensive cryptocurrency market analysis. According to the same listing, CoinMarketCap MCP is powered by CoinMarketCap, which the listing describes as "the world's most-referenced cryptocurrency data platform." That ranking is the listing's own claim about the platform.

Two of the plugin's capability areas show the range of what it covers. The first is current market data. CoinMarketCap MCP gives access to real-time price quotes for cryptocurrencies and to global market metrics, among them the Fear and Greed Index. It also supplies BTC/ETH dominance data.

The second area is technical analysis. Here the listing names four methods that CoinMarketCap MCP supports:

- moving averages
- MACD
- RSI
- Fibonacci levels

Taken together, these two areas let a user of Claude with the plugin added look up a real-time quote, set it beside a global metric such as the Fear and Greed Index, and then perform technical analysis with any of the four named methods. All of this is presented under the CoinMarketCap name in the Claude marketplace, where the entry carries an "Add to Claude" link.